**Q: I'm new to the Claude API and picking a model for a coding agent. How much do I give up by choosing Claude Sonnet 5.5 over Claude Opus 5.5?**

In Anthropic's testing, the gap was about 9 points of accuracy, in return for paying about two fifths as much. The test was Anthropic's internal agentic-coding benchmark, 370 repository tasks checked by each repository's tests. Claude Sonnet 5.5 working alone at `high` effort, its default, scored 77.8% and cost $0.33 USD per attempt. Claude Opus 5.5 at its own default, `medium`, scored 86.6% at $0.84 USD. Effort is the setting that trades cost for intelligence. The Claude Sonnet 5.5 figure comes from one attempt per task.